**Q: I want Claude's text to show up in my UI as it's generated, but my Agent SDK app only gets whole blocks. How do I get the incremental pieces?**

Turn on partial messages. The Claude Agent SDK has a message type called `StreamEvent` that holds raw API streaming events, such as text deltas and tool input chunks, delivered in real time. It is emitted only when partial messages are enabled, which explains why you haven't seen it. The option name depends on the SDK language:

- Python: `include_partial_messages`
- TypeScript: `includePartialMessages`

Once the option is enabled, handle `StreamEvent` messages in your loop to render output live. If you only need to show what Claude did each turn, `AssistantMessage` is enough and partial messages can stay off.